**Q: I've spent years running up-front architecture reviews. I'd expect them to matter even more once AI is generating the code. Does Anthropic see it that way?**

Anthropic Deputy CISO Jason Clinton argues the opposite in his July 21, 2026 article on securing an AI-native software development lifecycle. A project security review (PSR), he writes, was originally designed to catch security issues before the lengthy and expensive coding process, when catching an issue saved months of re-development. Now that multiple prototypes of major features can be created in hours, he considers detailed architectural review a less critical gate. Anthropic still runs PSRs, in automated form, and connects the application to an internal knowledge index so that it captures context without creating an unnecessary speed bump.